**What does "CMEK" mean in Anthropic's admin docs?**

*A colleague put the acronym in our Claude planning notes with no explanation. Is it a kind of API key?*

It's an encryption key. CMEK stands for customer-managed encryption keys. Your organization creates the key in a key service that it runs in its own cloud account: AWS KMS, Google Cloud KMS, or Azure Key Vault. Anthropic then uses that key to encrypt certain data at rest, meaning data that Claude stores.

Note the word "certain". Your key doesn't cover everything, and some data stays under Anthropic's own key. The split depends on which product you use, such as Claude Platform or Claude Enterprise.